**Same depth of investigation, shorter list of findings**

A team moves its automated reviewer to a newer model and notices that minor bugs have vanished from the output, although the model appears to dig through the code as deeply as before. On Claude Sonnet 5, the cause may be wording in the review prompt. An instruction such as "only report high-severity issues," "be conservative," or "don't nitpick" might be applied more faithfully by Claude Sonnet 5 than by older models, so problems it did spot, particularly lower-severity ones, are judged below the bar and withheld.